"Can I fly my drone in Lisbon or Porto this weekend?" might lead Claude to request several weather lookups before answering. The Rust developer behind a drone-pilot helper needs code that keeps serving those requests until a final answer arrives.

The Anthropic Rust SDK (beta) handles this with a loop on the stop reason. While it equals `StopReason::ToolUse`, `tool_uses()` lists the calls, `parse_input()` turns each call's input into the tool's Rust type, and `result()` builds the answer. Claude's reply and the results are then appended and the request is sent again:

```rust
let mut reply = client.messages().create(&params).await?;
while reply.stop_reason == Some(StopReason::ToolUse) {
    let results = reply
        .tool_uses()
        .map(|call| {
            let GetWeather { city } = call.parse_input()?;
            Ok(call.result(format!("It's sunny in {city}")))
        })
        .collect::<anthropic::Result<Vec<_>>>()?;
    params = params
        .add_message(reply)
        .add_message(MessageParam::user(results));
    reply = client.messages().create(&params).await?;
}
```

`GetWeather` is the struct the tool was defined from, and `params` is declared `mut`.